**Which platforms restrict me to Fable if I offer Enterprise Frontier Safeguards to customers?**

Two do: Amazon Bedrock (bedrock-runtime) and Claude Models on Google Cloud (Google managed). On either one, Enterprise Frontier Safeguards (EFS) for customer traffic covers Claude Fable 5.2, Claude Fable 5.1 and Claude Fable 5, and nothing else. EFS is the feature that lets your eligible customers use supported models while their safety data sits in a bucket that you or they hold.

Both platforms offer it in beta through the Messages API. Each also has its own starting point: Bedrock has dedicated steps for applying and setting up, and the Google managed offering has its own Google Cloud setup steps for platforms, which replace the other setup steps.